The `AWS_BEARER_TOKEN_BEDROCK` environment variable makes the Anthropic Terraform provider stop when the provider block sets `platform = "bedrock"`. The reason is that Claude Managed Agents on Amazon Bedrock doesn't accept an Amazon Bedrock API key. Remove the variable from the shell or job before running Terraform. The provider then signs requests with AWS credentials from the default AWS credential provider chain or from the profile in `aws_profile`.

```bash
unset AWS_BEARER_TOKEN_BEDROCK
terraform apply
```